**Before I lean on Rystad material pulled in through Claude, I'd like to know how fresh it is. Can Ask Analytics tell me that?**

It can. One of the two functions of the Ask Analytics connector is reporting when Rystad Energy's analytics library was last synced, which tells you how current the material is. Among the connector's tools is one named `get_latest_sync_date`. Separately, when Claude finds relevant Rystad documents through Ask Analytics, it gives their dates and references, so you can see both the library's last sync and the dates of the individual documents.